**"Lay the groundwork" in AI Fluency for Scientists**

"Lay the groundwork" is a part of AI Fluency for Scientists, the beta course on Claude Academy. It advises developing a plan before giving an AI your work. That plan covers how you will collaborate with the AI and what data you feel comfortable sharing with it. Learners finish this part with an understanding of different approaches to collaborating with AI and with rules for what they want to share.